Atlan's AEO Skills plugin, listed in the Claude marketplace as "AEO Skills: AI Visibility Audit and Reports", runs an answer engine optimization (AEO) audit of the user's own website. According to its listing, the audit shows whether ChatGPT, Claude, Perplexity, Gemini and Google AI Overviews can reach and read the site's pages. It also shows whether they cite the site or name the brand, and what to improve for readers.